**If nobody on my team has touched the audit log settings, does Google Cloud record anything at all for Anthropic managed Claude?**

Yes, the Admin Activity logs in Cloud Audit Logs are always on for Claude Models on Google Cloud (Anthropic managed). Their scope is narrow, though. They cover the encryption key routes, along with some other organization-level routes that the IAM permissions page doesn't list. You'll also find an entry there when someone opens the Claude Console.

Be careful with that last kind of entry: it shows that the Claude Console was opened, but the logs can miss what the person does next. Most API routes, such as messages and files, belong to the other log type, Data Access logs, and those are off by default.